Claude Code v2.1.299 and v2.1.304 mark two steps in how `claude -p` limits apply to mods. From v2.1.299, a mod's prompts are refused once the run reaches its limit. From v2.1.304, the turns of subagents that a mod spawns count toward `--max-turns`. If a run with a limit set still goes past it, check the installed version in your shell and update Claude Code if it is earlier than v2.1.304:

```bash
claude --version
```